# Design Note: Response Format for a Triage Service on the Claude API

**Problem.** The service asks Claude to classify incoming bug reports. Free-text answers open with a preamble, and the application has to parse the classification out of the prose.

**Decision.** Use structured outputs, the Claude API feature that enforces a schema on the response. A preamble and a parsing step are the two conditions this feature is suited to, and both are present here.

**Content order.** The on-call engineer acts on severity, so the output shape places severity first, then the owning team, then a short summary. Leading with the actionable content makes the earliest output tokens useful.

**One stable schema.** A proposal to build the schema per request, tailored to each product area, was rejected. Any schema that is new or changed pays a one-time wait while it compiles, so per-request generation would keep incurring that wait. The service uses a single fixed schema and leaves its tool set unchanged between requests.

**Idle periods.** A compiled schema remains cached only for a while after it was last used. Latency measurements for this service should allow for that after quiet stretches.

**Follow-up turns.** Engineers can ask follow-up questions within a conversation. Switching to a different format for those turns was also rejected, because changing the structured outputs format mid-conversation invalidates the prompt cache, which holds the already-processed prefix of the conversation. The fixed schema is designed to serve both the first classification and the follow-ups.